A signed `compaction` block is the output of on-demand compaction, a Messages API beta that launched on the Claude API on September 14, 2026 with the `compact-2026-09-04` header. The block summarizes the messages that were sent. In later requests it goes first, replacing those messages. Recent turns may follow it word for word, and on models with preserved thinking, the thinking in those kept turns can stay valid.